**Q: Anthropic pushes teams to work in open channels, but I can still DM @Claude for something sensitive, can't I?**

Yes. In "Building effective human-agent teams" (June 24, 2026), Anthropic acknowledges that some interactions are sensitive and need to stay private between a single human and AI. For those, Claude Tag lets you send @Claude a direct message, or you can use the existing Claude.ai and Claude Cowork applications. According to Anthropic, these tools give Claude access to private information through your personal MCP connectors, and both the conversation and what you share with the agent remain private.